**Common fields on organization-level compliance activities**

`actor`, `type`, `id`, `created_at`, `organization_id` and `organization_uuid` are shared by organization-level activities in the Compliance API feed (`GET /v1/compliance/activities`), including `org_creation_blocked`, `org_data_export_started`, `org_data_residency_updated`, `org_deletion_requested` and `org_directory_resync_started`. The `actor` is one of several kinds, such as APIActor, UserActor or UnauthenticatedUserActor. The other five fields are optional: `type` defaults to the activity's own name, `id` and `created_at` are strings, and `organization_id` and `organization_uuid` are strings or null.